Some coding jobs take a long time and need little guidance along the way, and others have to keep going when you are no longer online. Both call for a session that survives a dropped connection, which is what Claude Code on the web provides. The work happens in the cloud, on infrastructure that Anthropic manages by default, and disconnecting does not stop it.